Most people stay on whichever model is the default, and the ones who change usually do so for a reason. Anthropic reported this finding as the explanation for why a model default works really well for Claude Code on Google Cloud. A default can stand alone or be paired with an allowlist that fixes the models each identity provider (IdP) group may use. Server-side enforcement of that allowlist, applied to every request, comes from the Claude apps gateway.